The `type` key of a BigQuery schema field names a column's data type. In the REST reference of the bigquery-api skill, part of the bigquery plugin in anthropics/claude-tag-plugins, it is one of fifteen values:

```
STRING, INT64, FLOAT64, NUMERIC, BIGNUMERIC, BOOL, BYTES, DATE,
DATETIME, TIME, TIMESTAMP, GEOGRAPHY, JSON, RANGE, RECORD
```

`RECORD` is the struct type and has nested `fields`. An array is written as any type with `mode: "REPEATED"`.